**Policy review: an overly broad grant on an EFS bucket**

A reviewer at your company needs to read transcripts and answer review cases in an Amazon S3 bucket used for Enterprise Frontier Safeguards (EFS) on Claude Platform. The draft IAM policy for that user contains this statement, plus `kms:Decrypt` on the bucket's key:

```json
{
  "Effect": "Allow",
  "Action": "s3:GetObject",
  "Resource": "arn:aws:s3:::<bucket name>/*"
}
```

**The resource is too wide.** One key encrypts everything, including retained data in `slab/`, `media/`, `slab-manifest/` and under `safeguards-data/`. Give no S3 grant on those folders. Limit `s3:GetObject` to `transcripts/` and the four review folders: `review-cases/`, `review-responses/`, `review-summaries/` and `review-notices/`.

**Listing is missing.** Add `s3:ListBucket` with an `s3:prefix` condition naming the same folders. Earlier versions take `s3:GetObjectVersion` and `s3:ListBucketVersions` under identical limits.

**Responses cannot be written yet.** They require `s3:PutObject` on `review-responses/*`, with `kms:GenerateDataKey` and `kms:Decrypt` on the key. The user must upload with the bucket's default encryption, because Anthropic cannot read a response encrypted under another KMS key.

**The location is right.** These grants belong in the user's own IAM policy, and nothing that the Terraform setup created has to change. The key is a symmetric encrypt/decrypt key with rotation on and a 30-day deletion window. Its policy lets your AWS account root administer it and lets S3 encrypt inventory reports with it.

**One limit remains.** A narrow policy for this user does not restrain others in the account. Whoever can create IAM roles, or holds wide S3 and KMS rights, can read transcripts, review files and file metadata, delete files and cut off Anthropic's access.